**Users of our chat app can switch integrations on and off whenever they like, which changes the available tools. How do we support that and keep Claude's reasoning intact?**

Avoid rebuilding the tool list on each toggle. With preserved thinking on the Claude API, models such as Claude Fable 5.1 run a prefix check on replayed thinking blocks, and adding or removing a plain tool (`tool_set_changed`) or editing one (`tool_schema_changed`) invalidates the thinking minted earlier. Keep each tool's text frozen for the entire conversation, and add or withdraw tools by reference. A second route exists in beta: under `inline-tools-2026-09-15`, you can append a `tool_addition` that carries the new definition, so the tool arrives as an addition to the history and nothing earlier is rewritten.